**Telling two similar MCP tools apart**

To separate two tools that do nearly the same job, have each one's description state when the other is the right choice. A tool named `get_user`, for instance, can be described as "Fetch a user by ID. If you only have an email, use find_user_by_email." The second sentence sends the email case to the sibling tool. This technique and the example are given in the tool-design reference that ships with the `build-mcp-server` skill of the `mcp-server-dev` plugin.